Owen sells ceramic mugs and is puzzled by a draft post. The fonts, colors and layout look polished, but blank white boxes sit where the mug photo and the headline belong, and no error was reported.

This matches a failure described in the gotchas file of the social-content-engine skill, part of Anthropic's small-business plugin. According to that file, Canva autofill, which fills a template's fields with supplied values, silently renders empty placeholders when a field value is missing or when the referenced `asset_id` (an uploaded image's identifier) doesn't exist. The result is a professional-looking template with blank white rectangles in place of the product photo and headline. The remedy it gives Claude is to inventory every autofill field, upload missing product images and confirm all field values with the owner before generating.